# The iOS Meeting SDK Baseline in the Zoom Plugin

The Zoom plugin is a partner-built Claude plugin in Anthropic's `knowledge-work-plugins` repository on GitHub. It helps with planning, building and debugging Zoom integrations. Its Meeting SDK skill keeps a short iOS reference on versions at `partner-built/zoom-plugin/skills/meeting-sdk/ios/references/versioning-and-compatibility.md`.

That file begins by stating what it was checked against. The local iOS Meeting SDK package it observed was `v6.7.5.33005`. For documentation, its baseline was the iOS Meeting SDK docs tree as it stood when the crawl captured it. Both are observations from one moment, so the version number identifies the package that was examined and makes no claim about the newest release available today.

The first compatibility practice in the file concerns the same kind of identifier. Developers are told to pin the exact SDK package release, which means fixing the project to one specific release of the Zoom iOS Meeting SDK. A project built on the observed package would therefore be pinned to the full string `v6.7.5.33005`.

Finding the matching documentation takes one extra step. Under the heading "Contradiction/Drift Notes", the file records that the `README.md` shipped in the SDK package points to the generic Meeting SDK docs root. The platform documentation for iOS lives elsewhere, at `/meeting-sdk/ios/`. A developer who follows the package's own link arrives at the general entry point and still has to go to `/meeting-sdk/ios/` for the iOS material.